After receiving a proposed policy redraft, a user picks one of five directions. If the rule's status is in doubt or the policy owner can't be reached, watch and wait puts a revisit note in the gap tracker. If the change goes beyond the policy owner's authority, it can be escalated to the owner or GC. The other choices are applying it and getting sign-off, asking for more information on one particular change, or something else entirely. This menu ends the Policy Redraft Memo produced by `/regulatory-legal:policy-redraft` in Anthropic's claude-for-legal repository.